**Confirming that a webhook signature matches**

To reduce the risk of a replayed request, a Zoom webhook whose `x-zm-request-timestamp` differs from the current time by over 300 seconds is turned away. A fresh request is then authenticated by building the string `v0:${ts}:${rawBody}`, hashing it with HMAC-SHA256 under the secret, and putting `v0=` before the hex digest.

```ts
const msg = `v0:${ts}:${rawBody}`;
const expected = `v0=${crypto.createHmac('sha256', secret).update(msg).digest('hex')}`;
```

The result has to match the `x-zm-signature` header. The Zoom plugin in anthropics/knowledge-work-plugins implements this check as `verifyWebhook`.